The output of CodeRabbit's Claude-based planning system is a collaborative product requirements document (PRD). As Anthropic described it on May 27, 2026, the PRD is created with full context, validated by stakeholders across the team and reviewed before implementation starts. Claude Code then picks it up and generates a fine-grained implementation plan from it. The plan serves as a shared artifact that captures what was decided and why, which helps teams avoid rework, validate later that the output matched the original intent, and onboard new engineers.